**Does the `claude-tag` filter leave out DMs that bill to a seat?**

*My assumption is that `products[]=claude-tag` only covers what hits our org's balance, so DMs from people with connected Claude accounts are excluded. Right?*

That assumption is wrong. On the Analytics API's beta cost endpoint (`/v1/organizations/analytics/cost`, for Claude Enterprise organizations), `products[]=claude-tag` limits the report to Claude's usage in Slack. It covers, for example, Claude Tag's work in channels and DMs from members who haven't connected a Claude account. One-to-one DMs from members who have connected a Claude account do bill to the sender's own seat, but they are reported under `claude-tag` as well, so the filter includes them. A report filtered this way can contain seat-billed DM spend alongside channel spend.